An agent built on the Claude API may need several sessions to finish its work, and at the start of each new session it has to recover its context. Design the agent's state artifacts, the saved state it picks up from, so that this recovery is quick. For a worked approach to that problem, look to the multisession pattern of the memory tool.